**Q: New to this. One response from Claude on `computer_toolset_20260801` held four `tool_use` blocks. Am I supposed to pick one?**

No, handle all four. Several computer actions in a single turn are called a batch action, and your application works through the blocks sequentially, in the order given.

As soon as one fails, stop executing. Suppose the third block fails: the fourth is never run, but it still gets an answer, using this exact text:

```
Not executed: an earlier computer action in this turn failed.
```

Each block you skipped receives that same reply. If your loop isn't ready for batches yet, the tool parameters let you limit Claude to one action per turn until it is.